**Q: Command and flags for setting up the claude-for-legal law-student plugin?**

A: Run the plugin's cold-start-interview skill:

```
/law-student:cold-start-interview
```

The skill's description names three occasions for it: a fresh install, a user saying "set up" or "get started", and re-probing connectors. Its argument hint lists two optional flags:

```
argument-hint: "[--redo] [--check-integrations]"
```

`--redo` runs the interview again when a completed profile already exists. `--check-integrations` is the flag for re-probing connectors, and it repeats only the check of which integrations are available. The skill lives at `law-student/skills/cold-start-interview/SKILL.md` in Anthropic's claude-for-legal repository on GitHub.